The operations lead at a 30-person distribution company wants an outside firm to help put AI to work, and she would prefer one that focuses on businesses her size. Anthropic's Claude Partner Network is a place to look. With the fall release of Claude for Small Business, Anthropic said it had begun identifying consulting partners and system integrators in that network who focus on SMBs, meaning small and medium-sized businesses. The first names were A.team, AnswerRocket, Bold Tech, Caylent, First Line Software, Grid Dynamics, LightCI, Loka, Praecipio, Rosetree Solutions, and The Agile Monkeys. Those eleven firms give her a starting shortlist. Anthropic described them as the beginning of the effort and said it planned to add more.